Before saving a conversation, a pharmacy shelf-planning agent "normalizes" each Claude API reply: it sorts content blocks by type, trims their contents, and discards any type it doesn't recognize. The request that carries a tool result then comes back as a 400 error.

Each of those steps can break a tool loop that uses thinking:

- Editing thinking blocks returns a 400 error.
- Reordering them returns a 400 error.
- Dropping only some blocks of a run returns a 400 error.
- Keeping `thinking` blocks while discarding `redacted_thinking` blocks leaves the turn incomplete and can also return a 400 error.

The unrecognized-type filter is easy to overlook, because `redacted_thinking` is a second block type that has to travel with `thinking`. The agent should bypass the normalizer for assistant messages in the loop and return each one exactly as received, in its original block order.